**Do I have to call a skill by name every time, or does Claude work out when to use one?**

You don't have to name it. In claude.ai or the Claude desktop app, describe your task as usual, and Claude loads a skill when two conditions hold: the skill is turned on, and your task matches the skill's description. If you'd rather choose the skill yourself instead of relying on that match, type `/` in the message box and select the skill you want.